**Q: Once I kick off a Cowork task, is it a black box until it finishes? I'd hate to find out at the end that it used the wrong contract template.**

You can follow along as it runs. Cowork has a progress panel that displays which files Claude is reading and what it is doing at each step. If you see Claude open the wrong template, or anything else looks off, you can steer the work while it is still in progress instead of waiting for the end. During a vendor onboarding batch, for instance, the panel lets you see whether Claude is reading the tracker and templates you meant it to use.